Companies, connections, dashboards, planning tables and tags are the five kinds of Cube object that have a dedicated listing tool available to Claude. The matching tool names, in that order, are `list_companies`, `list_connections`, `list_dashboards`, `list_planning_tables` and `list_tags`. They come with the Cube MCP server, which appears in the Claude marketplace under the Cube Software entry.